# Timeline: proxies, certificates and network paths in Claude Code

This timeline covers network changes that Anthropic shipped or announced in the Claude Code 2.1.352 changelog.

**With 2.1.352: new request paths for some plans.** Pro, Max and Ultra sessions that have custom certificate or TLS settings now send some model requests to paths under `/v1/messages/`. Proxy rules should match the `/v1/messages` prefix.

**With 2.1.352: local ports in the sandbox.** The setting `sandbox.network.allowLocalPorts` was added for macOS. It lets commands that run in Claude Code's sandbox connect to specific localhost ports.

**With 2.1.352: Node programs in the sandbox.** On macOS and Linux, Node's `fetch` and `https` may be unable to reach a host that the sandbox allows. In that case Claude is now told to retry with this variable, which sandbox auto-allow accepts as of this release:

```
NODE_USE_ENV_PROXY=1
```

**With 2.1.352: the Claude apps gateway.** Its default models were updated, and staying on an older Opus or Sonnet takes `ANTHROPIC_DEFAULT_OPUS_MODEL` or `ANTHROPIC_DEFAULT_SONNET_MODEL`. To see what is available, a user opens `/model`, which behind such a gateway now lists the versions of Opus, Sonnet and Haiku that the gateway offers.

**January 5, 2027 or later: a wider group.** The 2.1.352 changelog announced that all paid subscriptions behind a proxy or a custom CA will send some requests to paths under `/v1/messages/`. The advice for that later change is the same: match on the `/v1/messages` prefix.